To enable the playground skill in Claude Code, a user adds a plugin to the Claude Code configuration. The skill includes templates for common playground types, playgrounds being interactive explorers that each live in one self-contained HTML file. The plugin to add is the Playground plugin, located at plugins/playground in Anthropic's claude-plugins-official repository.